**What does "Consent required" mean next to a Claude Desktop on 3P key? Will users see a prompt no matter how I deploy it?**

The approval step concerns only values that come from a bootstrap server, the endpoint that returns per-user configuration. In Claude Desktop on third-party (3P) deployments, a bootstrap-delivered value for a "Consent required" key applies only after the user approves it, unless machine-scoped device management set that server's address. The `trustBootstrapDelivery` key overrides this default: `true` skips the prompt, and `false` has users asked even when a machine-wide profile sets `bootstrapUrl`.

No approval is needed when the value is set in an MDM profile, the local configuration file or the Enterprise Admin Console.